The zoom-video-sdk-react-native skill, part of the partner-built Zoom plugin for Claude, comes with operational and troubleshooting material for React Native apps on Zoom Video SDK. Its `RUNBOOK.md` is a 5-minute preflight and debugging checklist. Three troubleshooting pages accompany it: Common Issues (`troubleshooting/common-issues.md`), Version Drift (`troubleshooting/version-drift.md`) and Deprecated and Contradictions (`troubleshooting/deprecated-and-contradictions.md`).